**Metrics for a live Claude moderation system: which ones, and what do I do with them?**

Track measures such as precision and recall, and check them regularly after deployment. Content moderation is a classification problem, so these apply directly: precision is the share of flagged messages that deserved flagging, and recall is the share of violating messages that were caught. The recommended practice for moderation on the Claude API is a continuous loop. Assess performance, then use the data to refine three things iteratively: the moderation prompts you send to Claude, your keywords, and your assessment criteria. Measure again after each revision so the next round of changes rests on current numbers.